A workshop facilitator uses a voting app during Zoom sessions. Sometimes she wants the whole room to join in, and sometimes only one chosen colleague. Her developer needs to know which calls bring other people into the app.

The Zoom Apps SDK (`@zoom/appssdk`) groups five such methods as Meeting Action APIs, according to the API reference in the Zoom plugin for Claude:

```javascript
await zoomSdk.shareApp();
await zoomSdk.sendAppInvitation({ participantUUIDs: ['uuid1'], action: 'open' });
await zoomSdk.sendAppInvitationToAllParticipants();
await zoomSdk.sendAppInvitationToMeetingOwner();
await zoomSdk.showAppInvitationDialog();
```

Only `sendAppInvitation` takes options: an array of `participantUUIDs` and an `action`, here `'open'`. That is the call for the chosen colleague, whose UUID goes into the array. For the whole room the developer uses `sendAppInvitationToAllParticipants()`. The remaining three, `shareApp()`, `sendAppInvitationToMeetingOwner()` and `showAppInvitationDialog()`, are also called with no arguments.